The service account on your federation rule must be a member of the tunnel's workspace, and the rule's scope must include `workspace:manage_tunnels`. If either is missing, the setup component of an MCP tunnel on Claude Platform (research preview) completes its OIDC JWT exchange and then gets `403` from the Tunnels API. Set the scope, and add the service account to that workspace.